**Q: In the S&P Global earnings preview skill, Claude finishes all its Kensho searches and then saves the notes in one go, correct?**

No. The `earnings-preview-single` skill in the partner-built S&P Global plugin (Anthropic's `anthropics/financial-services` repository) tells Claude to append results to `/tmp/earnings-preview/kensho-findings.txt` immediately after each Kensho Grounding `search` call, without waiting until all searches are done. Writing raw data to files right away protects it from context window compression. Each entry records the query used, the date run and one of five categories. Every finding gets its excerpt, source URL and publication name, plus the date if available:

```
=== SEARCH: "[query used]" ===
DATE_RUN: [today's date]
CATEGORY: [estimates|analyst_ratings|risks|news|sector]

FINDING_1: [key finding or excerpt]
URL_1: [source URL from search result]
SOURCE_1: [publication name, date if available]
```